Someone might want to design a party game for a club, create a card game for a couple, or make a board game for family, for friends or as a present. Another person might simply ask for a game idea. Both kinds of request, wanting to make a game to play together and asking for an idea, appear as use cases in the description of a skill listed on the Claude marketplace. That skill is named `board-game-design`, and it comes as part of the Board Game Design plugin.